**LLM gateway and network requirements for Claude Code**

An LLM gateway is the option for a Claude Code deployment that needs a single endpoint in front of multiple API providers, or centralized logging of requests. Separately, Claude Code has proxy and firewall requirements, and these hold for every provider: Claude for Teams / Enterprise, Claude Console, Amazon Bedrock, Google Cloud's Agent Platform, and Microsoft Foundry alike.